**How to drop the beta prefix from Admin API calls**

The Admin API manages an organization programmatically. On September 30, 2026, its SDK and CLI methods left beta for ten areas: organization info, members, invites, workspaces, API keys, rate limits, service accounts, workload identity federation, customer-managed encryption keys, and compliance settings.

**Step 1. Upgrade to the release that made the move.**

| Client | Release |
|---|---|
| Python SDK | 1.10.0 |
| TypeScript SDK | 0.130.0 |
| C# SDK | 12.52.0 |
| Go SDK | 1.77.0 |
| Java SDK | 2.67.0 |
| PHP SDK | 0.53.0 |
| Ruby SDK | 1.75.0 |
| `ant` CLI | 1.37.0 |

**Step 2. Locate the beta call sites.**

```bash
grep -rn "client.beta.organization" .
grep -rn "ant beta:organization" .
```

**Step 3. Rename them.** In SDK code, `client.beta.organization` becomes `client.organization`. In shell scripts, `ant beta:organization` becomes `ant organization`. The listed releases kept both beta paths, so scripts can be converted one at a time after the upgrade.

**Step 4. Search for a deprecated model while the repository is open.**

```bash
grep -rn "claude-sonnet-4-5-20250929" .
```

That ID is Claude Sonnet 4.5, whose deprecation was announced the same day. Unlike the rename, this item came with a deadline: the model's retirement on the Claude API was set for November 30, 2026, and Anthropic recommended migrating to Claude Sonnet 5.5. Schedule any matches from step 4 ahead of the renames from step 3.